**How to trace failures through an eval runner you inherited**

Before relying on an existing eval of a Claude API application, read the runner's code and follow each kind of failure to the place where it is recorded.

1. **List the failures.** There are six to follow: a timeout, an API or rate-limit error that remains after retries, unparseable output, a response cut off at `max_tokens`, a tool that threw, and a grader that itself failed.

2. **Look for silent scores.** If any of these ends up as a 0 or as a pass among real answers, the headline number is contaminated. Either direction is a defect.

3. **Check the fork.** The runner should ask whether the attempt yielded scorable output. If it did not, the destination is the `errors.jsonl` sidecar, with a failure class attached. If it did, the destination is a `results.jsonl` row with `stop_reason`, plus `status: truncated` when the response reached `max_tokens`.

4. **Read the sidecar.** Entries should be classed as harness/serving error, timeout or served-model mismatch, the last meaning that a model other than the requested one served the call. Such an attempt does harm in `results.jsonl`. It occupies the `(case, rep)` slot, which identifies one repetition of one case, so resume is blocked and a plumbing fault is scored against the model.

5. **Follow schema stops separately.** A `schema_enforcement_failed` stop that the application does not recover from is a graded outcome. It needs its own metric, as refusals do, and its partial output must never be marked as passing.